**Q: I usually just glance at the AI's final answer and either keep it or toss it. Does the AI Fluency course teach a better way to judge and improve what I get?**

It does. "AI Fluency: Framework and foundations" on Claude Academy teaches you to critically evaluate three things: AI outputs, AI processes, and AI behavior. The final answer is therefore only one of the things you examine. You then learn to refine results through the Description-Discernment loop. The loop joins two competencies of the course's 4D framework: Description, which is communicating clearly with AI, and Discernment. That gives you an option besides keeping or discarding the first result.